The internal-investigation skill in Anthropic's employment-legal plugin (claude-for-legal repository) handles an existing memo differently from a first draft. Claude is told to read the memo and the investigation log, then find entries added since the last draft by comparing each entry's `date_logged` with the memo's last-updated date. It reports new entries, new issues, new conflicts and resolved gaps. It also lists what needs updating among the factual findings, credibility entries, conclusions and Appendix A chronology entries.